**Q: Despite its name, the StockPilot weekly-report skill covers more than the weekly report, doesn't it? I recall it choosing a report type from how the request is phrased.**

You recall correctly. The skill, from Anthropic's Code with Claude 2026 StockPilot workshop, distinguishes four cadences, meaning kinds of report, by their trigger phrasing. "Run the check" or "the sweep" signals the Daily report. "The report" or "weekly review" signals the Weekly report, which is tied to Monday. "Supplier review" signals the Monthly one. Anything else counts as Ad hoc and is scoped to what was asked. When a request doesn't say which cadence it means, the skill tells Claude to infer it from the wording.